Fast recovery from a bad release depends on having something safe to return to. Consider a CRM operations Skill whose new version starts failing evaluations once production agents are using it. A team that retained the prior version can switch back at once, and immediate reversion to the last known-good version is the recommended response. For enterprise Agent Skills on Claude Platform, this practice is called the rollback plan.